**Why compact boundaries are missing from a transcript read**

Code that filters a past session's messages for the `"system"` role finds nothing by default in the TypeScript Agent SDK, because `getSessionMessages()` returns only user and assistant messages unless told otherwise. Compact boundaries are system messages, so they are omitted too. The switch that brings them in is `includeSystemMessages`, whose default is `false` and which must be passed as `true` in the options.

```typescript
import { getSessionMessages } from "@anthropic-ai/claude-agent-sdk";

async function systemOnly(sessionId: string) {
  const messages = await getSessionMessages(sessionId, {
    includeSystemMessages: true
  });
  return messages.filter((msg) => msg.type === "system");
}
```